**"Your admin" in Claude Tag troubleshooting**

Claude Tag is Claude in Slack, where you mention `@Claude` in channels and DMs. Many of its fixes end with sending something to "your admin." That phrase means the person who manages your organization's Claude account at claude.ai. This is often a different person from your Slack administrator. If you can't name your Claude admin, ask whoever set Claude up in your Slack workspace.